# First lesson for a new operator: access, the dispatcher and the images you own

**Getting in.** Self-hosted Claude Managed Agents requires granted access. An organization without it asks its Anthropic account team. If your Claude Console organization has access already, sign in to the Claude Console and switch to that organization.

**Who looks after sandboxes.** On Kubernetes, an environment's sandboxes are managed by the dispatcher. It runs as the `cma-dispatcher` Deployment, and you address it through that environment's namespace, as in `kubectl -n cma logs deployment/cma-dispatcher`, with the real namespace in place of `cma`.

**Images that customizations make your responsibility.** Ask your team which of these three Kubernetes customizations it uses, because each one means building and pushing an image on every upgrade.

- An egress gateway needs its image, tagged identically to the new release's other images.
- A sandbox image of your own needs a rebuild. Beforehand, compare your Dockerfile with `kubernetes/sandbox/Dockerfile` from the new release's archive.
- The Files API, when used to copy files in and out of sandboxes, needs `cma-filesync` built from the new archive.

**Check yourself.**

1. Which component's log would you read for an environment's sandboxes? The dispatcher's, in that environment's namespace.
2. Your team has a custom sandbox image but uses neither the gateway nor the Files API. Which of the three image steps apply at an upgrade? Only the sandbox rebuild, after the Dockerfile comparison.
3. Is that comparison a one-time task? No, it is repeated against each new archive.